Recovery capabilities, as Anthropic's guide "Zero Trust for AI agents" describes them, enable rapid restoration of AI agents to known-good states after a compromise. They minimize the window in which compromised agents operate, and they limit blast radius, meaning how far the damage spreads. The guide explains their importance in one sentence: "When compromise occurs, speed determines damage."